The internal surface is one of the interface options in Anthropic's launch-your-agent skill for Claude Managed Agents. Under it, the agent-overview page that the skill generates doubles as a minimal spec/status view. When it suits the need, the skill also offers a generated interface as a tailored extension: graphical output, a results viewer over the Files/Sessions API, or a way to interact with the agent. Claude Code builds that interface in a follow-up session.